Fewer compactions and more of the conversation kept intact were the benefits Anthropic named when it stopped requiring extra usage for 1M context in its coding tool. (Compaction condenses a session's context.) Users on four plans, Max, Ultra, Team, and Enterprise, get the full 1M-token window by default, with no step on their part, when they run Claude Opus 4.6 sessions in Claude Code.